**`budget_tokens` remains the setting for two Claude 4.5 models**

`budget_tokens` sets the fixed thinking budget in extended thinking, the Claude API mode selected with `thinking.type` of `"enabled"`. On Claude Haiku 4.5 and Claude Opus 4.5 it is still the parameter to use, because extended thinking is the only thinking mode those models have. Requests to them keep the budget until they move to a model that offers adaptive thinking. Claude Opus 4.5 is deprecated as a model and has a retirement date and a replacement.